**I shared a mockup with Claude Code early on, then a lot more screenshots. Now Claude says it can't see the mockup. Doesn't it keep everything I attached?**

Not indefinitely. Each request has a ceiling on the number of images and PDFs (set by the API) and on their total size (set by Claude Code). If the upcoming request would go over either one, Claude Code drops a batch of the older images and PDFs from what it sends to the model. Anything dropped is no longer visible to Claude. If your mockup was among those older items, the fix is to share it again so it becomes part of the conversation once more.